**I administer Windows machines, and our Claude Code managed settings sit in `C:\ProgramData\ClaudeCode`. That's still the preferred location, isn't it?**

Not since Claude Code 2.0.58. That release made managed settings on Windows prefer `C:\Program Files\ClaudeCode`, on the condition that this folder exists. It also came with a warning about the path you use: the 2.0.58 changelog entry said that support for `C:\ProgramData\ClaudeCode` "will be removed in a future version." The entry did not name the version in which that removal would happen. Of the two folders, the one under `Program Files` is the location that takes precedence when present.